# Who approves an action in Claude Desktop on third-party deployments

An action that Claude attempts in Claude Desktop can be decided by the person, by Auto mode's safety check, or by the model provider. Version 19.39161.1, released on 2026-12-17, moved several of these decisions for third-party (3P) deployments.

**The safety check took over most connector writes.** In the Claude tab, Auto began to let its safety check rule on most write tools of built-in connectors, where an approval card had appeared before. Scheduled tasks were included. Microsoft 365 tools that send messages or change events continued to ask, and an administrator could keep the card for any other tool by setting that tool to `ask` in `toolPolicy`.

**The safety check also took over some shell reads.** Where Claude uses Anthropic's API directly, `blockReadsOutsideWorkingDirectories` changed for Auto mode. A shell command that might read outside the session's folders stopped asking, and the safety check decided instead. Claude's file tools went on refusing those reads.

**The person gained an override in the Code tab.** When Auto mode blocked a command, a new permission prompt let the person allow it. Scheduled runs did not show this prompt.

**The provider began checking shell commands in Manual mode.** In the Claude tab, the provider started to check shell commands even with Auto mode off, and a flagged command did not run. The change covered these platforms:

- Amazon Bedrock, except Sonnet 4.5, Opus 4.1 and older models
- Vertex AI
- Foundry
- Claude Platform on AWS
- Claude Models on Google Cloud (Anthropic managed)